Preferences, processes and domain expertise are the three things that a user would otherwise explain to Claude again in each new conversation. To avoid that repetition, the user can do the teaching a single time and get the benefit on every later occasion. According to Anthropic's "The Complete Guide to Building Skills for Claude", this is what a skill allows, a skill being a folder of instructions that teaches Claude how to handle a specific task or workflow.